Two volunteers at a food bank each try to reapprove a donor thank-you writer. Neither can approve for the Claude organization that the food bank originally connected. The vendor's troubleshooting chart expects a single error code for this mistake.

Linked billing in Claude Platform OAuth (beta) has two possible outcomes when the user profile that the app sends is already linked to an organization the person can't approve for:

- `access_denied`: the approval page has no organization to offer, and the person clicks the button that returns to the app.
- `user_profile_already_linked`: it might arrive instead.

The chart should route both codes to the same check of which account the volunteer signed in with. If the food bank wants to stay with its linked organization and an approval is still needed, someone with the Admin or Billing role there approves with the same profile.